**Is everything related to thinking on the Claude Messages API treated the same way under HIPAA, or are there carve-outs?**

There is a carve-out, and it concerns thinking titles. Turning off thinking, so that Claude answers with no reasoning up front, is HIPAA eligible on `/v1/messages`. Thinking titles, the beta feature tied to the `thinking-display-titles-2026-12-01` header, are not. The platform enforces the difference: when a request comes from a HIPAA-enabled organization and includes that beta header, it returns a 400 error instead of a response. For such an organization, the header has to be left off the request. Setting `thinking.type` to a thinking-off value that the model accepts, such as `"disabled"` on Claude Haiku 5.5, remains eligible.